**Removing or adding tools in a self-hosted worker**

A self-hosted worker does not have to keep the default toolset unchanged. With the Anthropic TypeScript SDK, `betaAgentToolset20260401` is imported from `@anthropic-ai/sdk/tools/agent-toolset/node` and `betaZodTool` from `@anthropic-ai/sdk/helpers/beta/zod`. The defaults can then be filtered by name and followed by a custom tool, here `myZodTool`:

```ts
tools: (ctx) => [...betaAgentToolset20260401(ctx).filter((t) => t.name !== "grep"), myZodTool],
```

The tool type matches the one used by `client.beta.messages.toolRunner`. The function shown runs once for every claimed session and receives that session's tool context as `ctx`. It is passed as the `tools` option of `client.beta.environments.work.worker(...)`.